At the end of an earnings update, the user gets a short summary: the result (BEAT / INLINE / MISS) with revenue and earnings per share (EPS), three key takeaways, updated versus prior fiscal-year revenue and EPS estimates, the rating (MAINTAINED / RAISED / LOWERED), and the new versus prior price target with upside. With it come the report `[Company]_Q[X]_[Year]_Earnings_Update.docx`, the PNG/JPG charts for reference, and, optionally, an updated XLS model where one is maintained. Anthropic's earnings-analysis skill in anthropics/financial-services defines this handover as Step 16.